Two data handling limits hold for Claude Managed Agents, which is in beta. HIPAA eligibility is absent, and so is eligibility for zero data retention (ZDR), with self-hosted Managed Agents under Legacy ZDR as the one ZDR exception. These limits are tied to three API paths, one each for agents, sessions and environments:

```
/v1/agents
/v1/sessions
/v1/environments
```